Heavy downloading of files from Claude Platform leaves an organization less room for uploads in the same period, and the same holds for list, retrieve, and delete calls. These five operations are counted together at the organization level. Messages API requests are not part of that count, because they fall under limits of their own. The shared allowance is the Files API rate limit.